Claude's two marking types, embedded text watermarks and Content Credentials (C2PA) on files, depend on support where the content is produced. Content generated through a platform, feature, or file type that didn't support a particular marking type may carry no detectable mark of that type. Content Credentials show the pattern: they are added when Claude creates a file, so they apply only where a platform offers Claude's file generation features, namely the Claude apps and the Claude Platform (API), including Claude Platform on AWS and Claude in Microsoft Foundry.